Fatima ships a chat app for Linux, macOS and Windows. One third-party helper ignores the polite request to quit, and her cleanup code, which sends Unix-style signals, has nothing to send on the Windows build.

Her app is a Model Context Protocol (MCP) client that runs servers as subprocesses over the stdio transport. In specification version 2026-07-28, forced termination is the last shutdown step, used after the client has closed the server's input stream and waited a reasonable time for it to exit. The mechanism depends on the operating system.

On POSIX systems, forced termination typically escalates from `SIGTERM` to `SIGKILL`. Windows does not have POSIX signals, so clients there can use `TerminateProcess` or Job Objects. Fatima keeps the signal escalation for her POSIX builds and adds a Windows branch built on one of those two.